**For a Zoom Team Chat migration, I believe there are endpoints that return the Zoom IDs of migrated channels and users. Is that true?**

That's true. The Zoom Team Chat API has two read operations for this in its Chat Migration tag, both under `/chat/migration/mappings/`:

```
GET https://api.zoom.us/v2/chat/migration/mappings/channels
GET https://api.zoom.us/v2/chat/migration/mappings/users
```

The first gets migrated Zoom channel IDs, with operation ID `getMigrationChannelsMapping`. The second gets migrated Zoom user IDs, with operation ID `getMigrationUsersMapping`. They are the only GET operations among the seven in that tag, as listed in the Zoom plugin's `team-chat.md` reference in anthropics/knowledge-work-plugins; the other five use POST.